The Claude connector developer portal stores the OAuth client secret of a listing that uses Anthropic-held client credentials (`oauth_anthropic_creds`) at the moment of submission, and it doesn't display the secret afterward. Reloading the page before submitting means the secret has to be entered again. After the directory listing is published, Claude uses that client for new connections. There are exceptions: for example, a client that an admin in the user's organization entered for the server's URL comes first, and Enterprise Managed Auth sign-ins, which connect an organization's users without a consent screen, don't use the portal client.